**Design note: per-customer workspaces on Claude Platform on AWS**

**Context.** Our service calls Claude through Claude Platform on AWS and gives each customer a workspace, a separate division of our organization's API usage.

**Access model.** We assign no members and no workspace roles. On this platform AWS identity and access management (IAM) governs who can call the API in a workspace, and that holds in the Claude Console as well. The same arrangement applies on Claude Models on Google Cloud (Anthropic managed), using that provider's IAM.

**Request routing.** Each request states its workspace in a header. Workspace IDs carry the `wrkspc_` prefix:

```
anthropic-workspace-id: wrkspc_01JwQvzr7rXLA5AGx3HKfFUJ
```

**Policies.** Access to a workspace is granted or denied by IAM policies that name its Amazon Resource Name (ARN). We will write policies so that each IAM principal is limited to the workspace of a single customer.

**Known gap.** Those policies do not describe everything visible through the Claude Console. A Console session spans the whole organization, and some Console pages bypass IAM checks. We treat Console access as a separate question from the per-workspace API policies.

**Portability.** This design would not carry over unchanged to Claude Models on Google Cloud (Anthropic managed). There the workspace is named in the base URL, and IAM roles attach to the Google Cloud project, which makes a role valid for all workspaces in the project. A move would require rethinking how principals are confined.